**Q: Why can't I find `build-report.mjs` in my Claude API skill folder? Did the extraction fail, and what am I missing out on?**

Your copy is normal. Neither `build-report.mjs` nor its `lib/` directory is extracted with the skill, so it is usually absent. It is the full eval report viewer, which offers a sortable per-case table with every metric's score and side-channel columns, click-through transcripts with rendered tool calls and attachments, per-round diffs, and trend charts. When it isn't next to the lite builder in the skill's `shared/evals/report/` directory, run `build-report-lite.mjs`, which is always extracted. Don't go looking for a substitute in your project, since a file of that name found anywhere outside the skill directory should not be run.